Customer-owned storage in Enterprise Frontier Safeguards (EFS, beta) handles expired Sealed Safety Data differently for each bucket type. In a Google Cloud Storage bucket, the bucket's own lifecycle rules delete it. In an Amazon S3 bucket on Claude Platform, Anthropic deletes it, though old versions and some objects stay longer. Sealed Safety Data is prompts, responses, and model reasoning in Anthropic's encrypted format, and its retention period is up to 28 days after the request is sent.